**Q: We have a huge repo. I'm guessing it's better to start Claude Code in the directories that matter for speed than at the top level. Correct?**

Correct, by Anthropic's advice for large codebases in "Optimize code performance quickly," dated October 6, 2025. The article says to run Claude Code, the agentic terminal coding tool, inside performance-critical directories such as `api/` or `core/`. Doing so avoids analysis of static assets or configuration files that don't affect performance. The article also says Claude Code identifies recurring inefficiencies and suggests architectural improvements that address multiple bottlenecks at the same time. Its examples are connection pooling, strategic caching and optimized database query patterns.